# Starting from real approvals to write a Claude Code permission pattern

You wrote a pattern to let Claude Code run a family of commands, yet it fails to match them. Instead of guessing at another pattern, let Claude Code show you the form it records. Run the task, approve each command at the interactive prompt, and then look at the entries saved to settings. Those entries are the starting point to generalize from. This step-by-step method is the recommended fix for a wildcard permission rule that doesn't match.